**Only the follow-up calls were reordered**

A subtitle-editing tool serializes its own payloads and caches a long style guide. Its author tidied the key order in the function that continues an interrupted job, but left the function for the opening call untouched.

The tool uses prompt caching and Resumable Messages, the beta feature that resumes a paused turn with a token, on Claude Models on Google Cloud (Google managed). There, the ordering rule covers every request body, so the opening call needs it too. `messages` must precede `resumption` and any other top-level field whose value changes during the turn. If this tool varies `stream` and `server_timeout_minutes`, a valid key order is:

```text
messages, resumption, stream, server_timeout_minutes
```

Sharing one serializer between both functions keeps them consistent. Had the tool used the Python, Go, Java, or PHP SDK, it would hold `max_tokens` constant for the turn instead.